**Celayix plugin for Claude: what tools does it ship?**

Eight of them. The Celayix plugin in the Claude marketplace, which connects an LLM to the hosted Celayix MCP server for querying workforce management data, provides `read_employees`, `read_shifts`, `read_customers`, `read_sites`, `read_services`, `read_shift_log`, `read_time_off_requests` and `read_qualifications`. Every tool name begins with `read_`. Most names line up with the data areas that Celayix lists for the plugin: employees, shifts, customers, sites, services, time off and qualifications. Shift data appears in two tool names, `read_shifts` and `read_shift_log`, which is why there are eight tools for seven listed areas.